One hot week sent sunscreen sales at a beach kiosk to 30 tubes a day, against 12 a day over the past four weeks. Tobias, who does the buying, asks which number to believe before he spends money on two months of supply.

The inventory-planner skill in Anthropic's Small Business plugin uses both, for different jobs, and names both on each line of its recommendations. The higher of the 7-day and 28-day rates (units sold per day over each window) says when the item runs out. The 28-day rate says how much to buy.

For the sunscreen, 30 a day sets the stockout date and 12 a day sets the order size. The skill warns that sizing a 60-day order off a one-week spike "is how cash ends up in a pallet," tied up in excess stock.